**Q: I coordinate a study site and was reading a draft protocol produced with Anthropic's clinical-trial-protocol skill. Which ways of reaching a no-show participant does the skill tell Claude to include?**

For a participant who may be lost to follow-up, meaning they have missed scheduled visits and are not answering, the clinical-trial-protocol skill in Anthropic's anthropics/healthcare repository lists seven contact methods:

- Phone calls, made multiple times and at different times of day
- Certified mail
- Email, if permitted by the IRB
- Text message, if permitted
- Contacting the emergency contact person, per consent
- Querying site staff or coordinators
- Checking medical records for recent visits

Three of these carry conditions: email depends on IRB permission, texting must be permitted, and reaching the emergency contact follows the consent.